**Why would my internal services ever see traffic from a Claude Code cloud session? I thought those all ran on Anthropic's servers.**

Not all of them do. A self-hosted environment lets Claude Code cloud sessions run on infrastructure you operate instead of on Anthropic's. Since the session then sits inside your network, Claude can call your internal services directly, and those services will see its requests.

Self-hosted environments are in public beta and available on Team and Enterprise plans. To get them, someone with the Owner role has to open the **Cloud environments** admin page at claude.ai/admin-settings/cloud-environments and turn on **Allow self-hosted environments**.